**Correcting or removing something Claude Tag saved**

When Claude has saved something out of date about a workspace or channel, an Owner of the Claude organization can change the entry or delete it. Claude Tag keeps this saved information in memory files organized by scope, meaning by workspace or by channel, and an Owner can read through them first. The place to do it is the Memory tab, found by selecting Claude Tag and then Activity in the admin settings sidebar.